Indexing a shipwreck archive's scanned logbooks with the Claude API takes a whole weekend, and the developer wants the temporary access token to last all 48 hours.

A Workload Identity Federation rule, the Claude Console setting that turns an identity provider's JWT into an Anthropic access token, cannot go that high. Its `token_lifetime_seconds` accepts 60 to 86,400 (one day) and defaults to 3,600. The long job still works with the default, because the SDK reruns the token exchange before the token expires.

The rule's default OAuth `scope` is `workspace:developer`, which grants the same access as a workspace API key, so the indexer needs no scope change. One exception matters when creating the rule: some products lock the scope for rules made from their own flow. Rules from the MCP tunnels create-tunnel modal, for instance, are scoped to `workspace:manage_tunnels`.